If Anthropic support raises a spend limit on behalf of a Claude Enterprise organization, a member's request for more usage can end up resolved favorably without an admin explicitly approving it. The same outcome can follow from another admin action that raised the member's limit, or from a plain explicit approval. The Spend Limits API records all three under one status, `approved`. Its counterpart, `denied`, is used when an admin turned the request down.